Breaking changes come with taking a Claude API application written in Python from a 0.x SDK release to a 1.x release, since that step crosses a major-version boundary of the Anthropic Python SDK. The place where they are written down is the SDK's own GitHub repository, `anthropics/anthropic-sdk-python`. On its `main` branch, the guide to open is `MIGRATION.md`, at `https://github.com/anthropics/anthropic-sdk-python/blob/main/MIGRATION.md`.